**`CLAUDE_CODE_FULL_SIGN_IN_LINK`**

`CLAUDE_CODE_FULL_SIGN_IN_LINK` is a Claude Code environment variable that, when set to `1`, prints the full sign-in link in place of the short one. It was added in Claude Code 2.1.330 (November 20, 2026), the release that also made the claude.ai sign-in link much shorter. It is meant for two cases: the short link shows an error, or a script reads values from the link.

```bash
CLAUDE_CODE_FULL_SIGN_IN_LINK=1 claude auth login
```